**Known endings and runaway errors: two cases for one parameter**

Suppose every valid response from your Claude API task ends in a string you can predict exactly. Or suppose you want to catch an error case before it turns into a long, runaway output. In both cases you need generation to halt when specific text appears, and a token count cannot express that condition. The feature that does this is the stop sequence, set through the `stop_sequences` request parameter.